Mei, a project manager at an architecture studio, asks Claude to summarize a forty-message thread about a delayed permit. While it works, she clicks a newly arrived email to see whether it is urgent, and Claude stops. Her workaround has been to sit with her hands off the mouse until each request finishes.

Claude for Outlook, the add-in available on Pro, Max, Team, and Enterprise plans, has a direct fix for this symptom: pin the Claude pane. The pane is the panel in Outlook where she types requests and reads Claude's answers, and pinning is how she keeps Claude open when she switches emails.

The order matters. Mei should pin the pane before she sends the request. With the pane pinned first, she asks for the summary of decisions made, open items, and who owes what, and then moves on through her inbox.